**Q: How do I tell "started sharing" from "stopped sharing" in the Zoom Windows Meeting SDK?**

Compare the `status` argument of the `onSharingStatus` callback. The Windows Meeting SDK architecture guide in the Zoom plugin (anthropics/knowledge-work-plugins) does this in a class called `ShareEventListener`, which inherits the screen share event interface `IMeetingShareCtrlEvent` and overrides that callback. It logs a start on `Sharing_Self_Send_Begin` and a stop on `Sharing_Self_Send_End`:

```cpp
class ShareEventListener : public IMeetingShareCtrlEvent {
    void onSharingStatus(SharingStatus status, unsigned int userId) override {
        if (status == Sharing_Self_Send_Begin) {
            std::cout << "[SHARE] User " << userId << " started sharing" << std::endl;
        } else if (status == Sharing_Self_Send_End) {
            std::cout << "[SHARE] User " << userId << " stopped sharing" << std::endl;
        }
    }
};
```

Those two values are the only ones the guide's example handles, and each log line includes the user ID.